**Q: Status says `complete`, so everything made it into Claude Enterprise, yes? I'm reading Claude Desktop's `history-import-status.json`.**

A `complete` entry can still have gaps. In this file (Claude Desktop 4.16336.0 and later), `gaps` lists the steps that found something and couldn't migrate all of it. Examples are a plugin Claude couldn't install, or local MCP servers left for **Settings > Privacy > Import**. The value `memory` means some memory stays only in the data of Claude (third-party), the app as it ran on your cloud provider.

The list doesn't shrink after a manual fix: if a user later adds the leftover items through **Settings > Privacy > Import**, Claude keeps the step in `gaps`. A value of `null` means an earlier release started the migration for this entry and didn't record gaps.